**`SDKCommandsChangedMessage` and MCP prompts (TypeScript Agent SDK)**

`SDKCommandsChangedMessage` announces that the available commands in a Claude Agent SDK session have changed, and it carries the full updated list in `commands`. On Claude Code v2.1.281 or later, it is also emitted when an MCP server's prompts join or leave that list. A typical case is a server that finishes connecting after the session has started.

```typescript
if (message.type === "system" && message.subtype === "commands_changed") {
  console.log(message.commands);
}
```